A trial forecast report could spend its pages on how the simulation model works, or on the things that make the forecast uncertain. Anthropic's Clinical Trial Forecast skill, in the anthropics/life-sciences repository, directs Claude toward the second choice: space and prominence go to "what is load-bearing for the forecast's uncertainty, not the model's mechanics". This instruction appears in the skill's report style guide, `prompts/STYLE_GUIDE.md`, under the heading "Attention proportional to load".